Nadia's nightly deploy job runs under its own service account on a shared Linux server. It began failing with permission errors on configuration files that Claude had just written during her remote coding session, although she could open those files herself.

The cause lay in Claude Desktop v6.28899.2 (2026-11-19). That release changed files that Claude creates over SSH or WSL in Code to follow a stricter login-shell umask, the mask that limits the permissions of new files. Other accounts may be unable to read them. Where a second account depends on files that Claude creates, as Nadia's deploy account does, the things to check are the permissions on the new files and the umask of the login shell on that host or in WSL.